A Claude Approvals policy file sets who has to approve a GitHub pull request. Two starter policies are available to copy, and the choice between them depends on whether Claude can approve. Under "Let Claude approve when Code Review passes", a pull request that passes Claude's review usually needs only its author. Under "Keep two people on each change", Claude only comments, and a pull request usually needs one person besides the author.